**Reviewing an old system prompt before using it on Claude Opus 5 with thinking off. Which lines could make XML tags show up in replies?**

With thinking disabled, Claude Opus 5 can emit `<thinking>` tags or other internal XML tags into its visible response. Two kinds of lines deserve attention.

First, delete any rule telling the model not to think or not to reason. On Claude Opus 5, that sort of instruction increases tag leakage.

Second, rewrite any line that bans thinking tags by name. Naming them is less effective than a general rule, such as:

```text
Do not include internal or system XML tags in your response.
```

If you are free to change the configuration, keeping thinking enabled at a lower effort level is the primary mitigation.